The context window of Claude Fable 5.2 (`claude-fable-5-2`) and Claude Mythos 5.2 (`claude-mythos-5-2`) holds 1M tokens. That one figure is both what you get by default and the largest window either model supports. Output has a limit of its own: each of the two models has a max output of 128k tokens. Both numbers are identical across the pair on the Claude API.